A furniture maker received upfront money from a café for tables he will finish next month, and he wants to count it in this month's sales. The P&L (profit-and-loss) narrative example in the month-end-prep skill of Anthropic's Small Business plugin flags this situation: customer deposits on an order that hasn't shipped yet are not revenue until delivery. The example calls it "a common SMB blind spot," SMB meaning small and medium-sized business.

In the sample, written for a candle maker's March 2024 results, the third item on the closing watch list reads: "You have USD 2,800 in deposits from the Petal & Bloom wholesale order that haven't shipped yet — those aren't revenue until delivery." The flag names the amount, the customer and the condition. Anthropic notes that the plugin does not provide financial or tax advice, and that outputs should be reviewed by the owner and, where appropriate, a qualified professional.